With `--debug`, the Anthropic CLI (`ant`) writes HTTP requests and responses to stderr. Redaction is narrow: it covers a fixed list of request headers, namely `Authorization`, `X-Api-Key`, `Cookie` and a few others. Everything else prints in full. That includes request and response bodies (prompts, uploaded files, vault secrets), response headers, and other request headers such as a token in `ANTHROPIC_CUSTOM_HEADERS`. Check the output before sharing it.

```sh
ant models list --format json --debug
```